**Q: Our owner-liveness-sweep run in claude-plugins-community just went red. My understanding is that `identity_changed` is the only finding class that fails the run. Is that right, and what does it mean?**

That's right. Among the finding classes of the `owner-liveness-sweep` action in anthropics/claude-plugins-community, `identity_changed` is the only one whose severity is to fail the run; the others are reported or informational. It fires when an owner login recorded in the committed baseline (`.github/owner-baseline.json`, which maps logins to GitHub account ids) now resolves to a different GitHub account id than the one recorded. When that happens, every marketplace entry under that owner needs review before any further bumps, meaning updates of a plugin's pinned SHA.